**Three names to remember: package, require, class?**

*Writing onboarding notes for Ruby devs who will call Claude. I keep guessing at names like `claude` or `anthropic-sdk`. What are the real ones?*

Neither guess is the name you want. The Anthropic Ruby SDK for the Claude API ships as a gem called `anthropic`, and that same word is what you require. The class you instantiate is `Anthropic::Client`.

Install it from a shell:

```bash
gem install anthropic
```

Then load it and build a client:

```ruby
require "anthropic"

client = Anthropic::Client.new
```

For your notes, the gem name and the require string are both lowercase `anthropic`, while the client class is capitalized and namespaced under the `Anthropic` module. Called with no arguments, the constructor looks for credentials in the environment.